# Release checklist: OpenTelemetry in a Go codebase with several paths to the Claude API

A Go codebase may reach the Claude API through a traced Anthropic SDK client, an untraced SDK client, and hand-written HTTP requests. Each path has its own item to confirm before shipping.

**1. Both registrations are present.** Setup through the `otel` package has two parts: the tracer provider, which produces spans, and the propagator, which carries trace context in request headers.

```go
otel.SetTracerProvider(provider)
otel.SetTextMapPropagator(propagation.TraceContext{})
```

**2. The provider is registered early enough.** `otel.SetTracerProvider(provider)` has to run before the first SDK call that should be traced. Check any call made during startup.

**3. SDK calls receive the span's context.** After `ctx, span := otel.Tracer("my-service").Start(ctx, "summarize_issues")` and `defer span.End()`, the new `ctx` goes to the SDK call. The application span then holds the SDK span, which holds the Claude API span.

**4. Requests that bypass the SDK inject context.** Raw HTTP code, or any client other than the Anthropic SDK, links Claude API spans to the application's trace by writing the active span's trace context into the headers:

```go
propagation.TraceContext{}.Inject(ctx, propagation.HeaderCarrier(req.Header))
```

**5. Clients meant to skip OpenTelemetry say so at construction.**

```go
quietClient := anthropic.NewClient(option.WithoutOpenTelemetry())
```

**6. Imports match the names in use.** `go.opentelemetry.io/otel` provides `otel.SetTracerProvider`, `otel.SetTextMapPropagator` and `otel.Tracer`. `go.opentelemetry.io/otel/propagation` provides `propagation.TraceContext` and `propagation.HeaderCarrier`.